The staff at a bakery chain want #weekend-banter to stay humans-only. Omar, their admin, keeps kicking Claude out by hand, and someone keeps bringing it back.

Claude Tag, the product that runs Claude in Slack, gives Omar a way to settle this. Removing Claude takes one command in the channel:

```
/remove @Claude
```

For a result that survives someone adding Claude again, he can turn off the **Enable Claude Tag in this channel** switch for the channel's scope in Claude Tag settings. Claude then stops responding there even if it's added back.

Some setups look different. If the **Slack** page in those settings has a single **Respond in channels** switch instead of per-channel switches, Omar should remove Claude from the channel and add a blocked channel pattern for the channel's name.